Correct, well-annotated information in a data model does not guarantee that an analytics agent will locate it. When the search space is vast enough, the agent can miss information that may well be there. Anthropic counts this among the three problems responsible for an overwhelming majority of inaccurate agent responses, and its June 2026 article "How Anthropic enables self-service data analytics with Claude" gives it the name "retrieval failure".